The Sandstone connector for Claude appears on the Claude marketplace under the tagline "Find and manage legal requests." It brings context from Sandstone, a system for legal departments, into Claude. Users can search past matters and agreements, pull up the history behind a request, and create or update work without leaving the conversation. Sandstone's listing adds, "Every piece of past work becomes precedent, not an archive."